**Q: My understanding is that the metrics command in Anthropic's Product Management plugin compares numbers against targets, not just spots trends. Do I have that right?**

You do. The `/metrics-review` command in Anthropic's Product Management plugin analyzes product metrics, identifies trends, compares the metrics against targets, and surfaces actionable insights. Trend spotting and comparison with targets are both part of the review.

The plugin's `metrics-tracking` skill addresses the same area and covers four topics: the product metrics hierarchy, goal setting with OKRs (objectives and key results), dashboard design, and review cadences.